**Archiving a vault versus deleting it in the Claude API**

A developer who wants to archive a vault calls a different Claude API endpoint from one who wants to delete it. Archiving is requested with `POST /v1/vaults/{vault_id}/archive`, and deleting is requested with `DELETE /v1/vaults/{vault_id}`, each with the vault's identifier substituted for `{vault_id}`. The beta Vaults API documents these as distinct operations, titled Archive a Vault and Delete a Vault.